`baton-task` is a skill in Baton, the persistent-memory plugin for Claude Code. It tells Claude to form the task before researching or acting on it. That involves recognising when a conversation has become a task or a decision, reading back what was already done and decided, and writing down the goal along with a checkable criterion.